**Why an empty connector list proves nothing**

The message "No installed connectors found" can appear while live, working connectors are present, according to a skill in Anthropic's Claude for Financial Advisors plugin. It comes from the `ListConnectors` tool, which in some clients shows a user-facing card and returns no data at all. Claude is accordingly told to treat an empty answer as unknown and never as "nothing is connected", and to run `ToolSearch` with the system's own name if that system's tools are absent from its tool list. This guidance is in estate-and-tax-brief.